**Can I get Claude to fix bugs in my code by itself, from a program I write?**

*I'm tired of copying files into a chat window and pasting the fixes back. Is there a way to write a script where Claude does the whole job without me stepping in?*

Yes. The Claude Agent SDK is made for building AI agents that work autonomously. A typical first project is an agent that reads your code, finds the bugs and fixes them, all without manual intervention. The SDK comes in two languages, Python and TypeScript, so you can pick the one you already use. The quickstart path has three stages: set up a project with the Agent SDK, create a file with some buggy code, and run an agent that finds and repairs the bugs automatically.